A hotel group's guest-messaging assistant comes with a wish list for its lone developer: bill each property for its share, warn when spending crosses a line, chart daily tokens, check whether prompt caching pays off, and hand accounting a spreadsheet file.

All five are common uses of the Usage and Cost API: cost attribution by workspace for chargebacks, budget alerts on spending thresholds, daily usage reports, cache efficiency measurement, and CSV export for finance teams. Detailed implementations are in the Claude Cookbook at platform.claude.com/cookbook. The API consists of `/v1/organizations/usage_report/messages` and `/v1/organizations/cost_report`, requires Admin API credentials, and is supported for Claude Console organizations, not Claude Enterprise organizations. It is a legacy API. If the hotel group is starting from nothing, the Usage and Cost Analytics API (beta) is the choice for new integrations and offers more grouping and filtering dimensions.